An apprentice electrician notices that he can look up any answer in seconds but cannot recall it a week later. He wants to know what method a study tool uses before he relies on it. Kuliko AI, a partner plugin in the Claude marketplace, states its approach in its listing: it is built on "proven learning science like spaced repetition and active recall". Spaced repetition means reviewing material at intervals over time, and active recall means retrieving an answer from memory instead of rereading it. Kuliko says the aim is real understanding instead of memorized answers, and describes its AI as "designed for mastery—not shortcuts". The listing puts the reasoning this way: "Finding an answer isn't the same as being ready."